**When telemetry from Claude Desktop sessions carries the gateway token**

Telemetry exports from a Claude Code session embedded in Claude Desktop include the Claude apps gateway session token in one case only: the export address is the gateway itself. Exports bound for any other collector go without the token. These embedded sessions are not redirected to the gateway the way `/login` sessions are; the address they use is whatever is configured in `OTEL_EXPORTER_OTLP_ENDPOINT`.